A consultant who rides Indian Railways every week has built up saved journeys and watched trains, and he is curious what else his Claude connector offers beyond looking up trains and seats. The RailCore connector's tool list also contains these seven names:

```
list_my_trips
list_my_watches
stop_watching_train
get_my_preferences
set_my_preferences
read_ticket_text
railmadad_complaint_draft
```

His saved trips, train watches and preferences belong to the RailCore account he signs in with. A train watch is RailCore's way of letting a user know when a train reaches a station. Should he want to end Claude's link to that account, he can disconnect at any time under Account, Sign-in and security, Connected apps on railcore.tech.